**Growing a text selection with the keyboard in fullscreen mode**

Holding Shift with an arrow key stretches the active selection in Claude Code's fullscreen conversation: one column for Left or Right, one row for Up or Down. If the selection hits the top or bottom edge, the viewport scrolls along with it. Shift+Home and Shift+End carry the selection to the line's beginning and end. In the `Scroll` context, the arrow combinations run `selection:extendLeft`, `selection:extendRight`, `selection:extendUp` and `selection:extendDown`, while the other two run `selection:extendLineStart` and `selection:extendLineEnd`.